**Reply to a colleague: Claude Mythos, AWS, and refusal retries**

You asked whether your Claude Mythos workload can use client-side fallback on AWS. That's the beta SDK middleware for the Messages API that takes a refused request and tries the next model you listed. The answer turns on the Mythos version and on which AWS route you use.

Rule out Claude Platform on AWS first. It supports the feature for nine models, and none is a Mythos model. Its list is Claude Fable 5.2, 5.1 and 5; Claude Opus 5.6, 5.5 and 5; Claude Sonnet 5.6 and 5.5; and Claude Haiku 5.5.

That leaves two Bedrock options, and they split by version:

| Model | Amazon Bedrock | Amazon Bedrock (bedrock-runtime) |
| --- | --- | --- |
| Claude Mythos 5.2 | No | Beta |
| Claude Mythos 5.1 | Beta | Beta |
| Claude Mythos 5 | Beta | No |

Mythos 5.1 is the only Mythos version supported on both. If other models are in your plans, both options also list Claude Fable 5.1, Fable 5, Opus 5.5, Opus 5, Sonnet 5.5, and Haiku 5.5. Claude Fable 5.2, Opus 5.6, and Sonnet 5.6 appear only under bedrock-runtime, alongside Mythos 5.2.

No single AWS route covers all three Mythos versions. For that, look at the Claude API, either Claude Models on Google Cloud option (Anthropic managed or Google managed), or Microsoft Foundry (hosted on Anthropic). Each supports twelve models in beta: Fable 5.2, 5.1 and 5, Mythos 5.2, 5.1 and 5, Opus 5.6, 5.5 and 5, Sonnet 5.6 and 5.5, and Haiku 5.5.